For an Agent Skill script to fit into a pipeline, its results need to be readable by tools like `awk`, `cut` and `jq` as well as by the agent itself. Columns lined up with spaces are difficult for programs to parse, while a line such as the one below leaves no doubt where each field begins and ends.

```
{"name": "my-service", "status": "running", "created": "2025-01-15"}
```

Skill authors should therefore choose a structured format (JSON, CSV or TSV) over free-form text or whitespace-aligned tables.